Once a script knows the `svac_...` ID of a Claude Platform service account used for Workload Identity Federation, it can inspect or change that one account directly. Inspection is an HTTP `GET`, while a change is an HTTP `POST`. Each request carries an `org:admin` OAuth token plus the API version header, and each goes to the Admin API at `https://api.anthropic.com/v1/organizations/service_accounts/{service_account_id}`.